# Codebase audit: finding assumptions left over from extended thinking

Use this audit on a project that calls the Claude API and is preparing for adaptive thinking, the mode set with `thinking.type` of `"adaptive"`. Extended thinking is the older mode, set with `"enabled"` and a `budget_tokens` value.

**Search for `"enabled"` and `budget_tokens`.** Write down the model behind each match. A match needs migration in two cases: it calls Claude Opus 4.6 or Claude Sonnet 4.6, where the request still works but the mode is deprecated, or it is about to move to a Claude 4.7 or later model. Matches that stay on Claude Opus 4.5 or Claude Haiku 4.5 keep their budget.

**Search for validators on message history.** Some projects assert that the last assistant turn opens with a thinking block, because extended thinking demands exactly that. Adaptive thinking has no such rule, and the final assistant turn can start with a block of any type. An assertion of this kind can be relaxed for adaptive requests.

**Search for guards around forced tool use.** Code may block the combination of thinking and forced tool use, since extended thinking returns an error for it. Under adaptive thinking the behavior varies by model. Tie the guard to the target model instead of deleting it everywhere or keeping it everywhere.

**Search for places that render thinking text.** Logs, debug views and user-facing panels all count. If the target is a Claude 4.7 or later model such as Claude Opus 5.6, the thinking text comes back empty unless `display` is set to `"summarized"`, so each of these call sites needs that setting.